**Q: What's `resume_reason` on a TypeScript Agent SDK result? Success only?**

`resume_reason` is an optional string on `SDKResultMessage`, the final message with `type: "result"`. It says why this turn continues one that a restart interrupted.

The field isn't limited to success. `SDKResultMessage` is a union of a success arm (`subtype: "success"`) and an error arm (`"error_max_turns"`, `"error_during_execution"`, `"error_max_budget_usd"` or `"error_max_structured_output_retries"`), and `resume_reason` is declared on both. That sets it apart from fields such as `ttft_ms`, which exist on the success arm alone. You can read it without narrowing on `subtype`, as long as you allow for its absence:

```typescript
if (message.type === "result" && message.resume_reason !== undefined) {
  console.log("continued after restart:", message.resume_reason);
}
```